**I've got several credentials floating around for the Claude API. Is there a command that tells me which one `ant` ends up using, and when my login runs out?**

Run `ant auth status`. The `ant` CLI resolves credentials in a fixed order where the first match wins, and this command shows which credential source and which profile won. It also lists the token's `expires` time and the `Config dir`, the folder that holds your profiles.

```sh
ant auth status
```

Read the output as information for a person debugging authentication. The command reports status only, so don't script against its exit code as a health check, for instance by letting that code decide whether a script continues.